## Provider details on a developer's computer

An AWS account ID can end up on a developer's computer inside the Amazon Bedrock inference profiles that Claude Code notes when using an Enterprise Admin Console connection. The same credential-free record lists the organization's ID and either the gateway's host or the cloud provider with its region, project, resource, base URL host, and AWS profile. In-app Entra ID sign-in contributes Microsoft's sign-in address with the tenant ID. In-app Workforce Identity sign-in contributes the identity provider's address, as does signing in to a gateway or Amazon Bedrock proxy through that provider. Claude Code writes this record to `~/.claude.json`.